# Following one request through a HIPAA-enabled Claude API application

A pharmacy service runs in an organization with HIPAA readiness, Anthropic's arrangement for processing protected health information (PHI) on eligible Claude API features under a signed Business Associate Agreement (BAA). PHI is any individually identifiable health information. One request shows where it travels.

**The message.** The prompt names a patient, and a scanned prescription is attached as a PDF. Prompts, Claude's responses, and attached images or PDFs are the typical homes of PHI. The file name and any metadata associated with the message can hold it too.

**The schema.** The request uses structured outputs, so the API compiles its JSON schema into a grammar and caches that grammar apart from message content. Tools with `strict: true` are handled the same way. The cached schema lacks the PHI protections that prompts and responses receive, so it has to stay generic:

```json
{
  "type": "object",
  "properties": {
    "patient_name": { "type": "string" },
    "medication": { "type": "string" }
  }
}
```

This schema describes fields and identifies nobody. A real patient's details in a property name, `enum` value, `const` value or `pattern` regular expression would break the rule against PHI in schema definitions. The actual name appears only in the prompt and in Claude's response, where HIPAA safeguards apply.

**The handoff.** The application forwards the result to an external messaging service. Anthropic's HIPAA readiness ends at this step, because data processed by third-party tools or services connected to an application is not covered.

**A different route.** Had the request gone through Amazon Bedrock or Claude Models on Google Cloud (Google managed), Anthropic's HIPAA readiness would not have applied at all. Those platforms are partner-operated, and their own compliance documentation governs.